Hiding a skill in Claude Code can be done to different degrees. To keep a skill away from the model alone, the value is `user-invocable-only`. Removing it from the model and from the `/` menu together takes `off`, while collapsing its description takes `name-only`. These values began working in release 2.1.129, and they belong to the `skillOverrides` setting.